Omar looks after the sign-in system at an accounting software company. A colleague is building a service that lets Claude reach customers' ledgers, and asks him whether their login flow follows rules that Claude understands. Omar knows the standard has been revised several times and needs to know which revisions count.

The service is an MCP (Model Context Protocol) server that uses OAuth, where each user signs in with their own account. Claude's OAuth client follows three versions of the MCP authorization specification, each named by date:

- 2025-03-26
- 2025-06-18
- 2025-11-25

Omar should compare the company's setup with these versions. Matching the version is only one check, because Claude's OAuth client differs from the generic MCP specification in a few places. He also needs to review client registration, the redirect URI, and token refresh against Claude's client.